Samir knows proteomics thoroughly, and his critiques of Claude's proposed experiments for using AI all come from that angle. He suspects that the real obstacle is his own working habits, a subject he has never studied.

The Claude Academy course AI Fluency for Scientists (beta) suggests extending feedback beyond your expertise by having Claude assess its work from the perspective of an expert in a field you don't know. Lesson 15 uses this prompt in the same chat:

```
If you were a world-class expert in behavior change, focused on helping scientists change how they work by using AI, what recommendations would you give me that would help make these experiments more effective? Remember, my goal is to transform how I work to take advantage of the power of AI.
```

Samir still makes the final call, deciding which of the recommendations to keep.